Upgrading within a tier is a cost lever that Claude API developers should examine ahead of a step-down. When a workload runs a model a generation or two behind the current one in its tier, the cheapest change can be the model string. In Anthropic's published runs the cheapest upgrade was often the new model at a lower effort setting. The saving is not guaranteed and has to be measured. The change also remains a migration: handle breaking changes, re-run the prompt audit, and re-sweep effort from the new model's default.